An event organizer has a presentation that mixes dark title slides with pale content slides, and she has carefully arranged its titles, subtitles and paragraphs. Her worry is that restyling it in Anthropic's look will leave dark words on dark slides or flatten her structure. The brand-guidelines skill in the GitHub repository anthropics/skills, a set of instructions for applying Anthropic's brand styling, addresses both concerns. When it styles text, it selects colors based on the background, a feature it calls "Smart color selection based on background". Its palette has roles that suit this: Dark `#141413` is for primary text, and Light `#faf9f5` is for text on dark. The skill also preserves the existing text hierarchy and formatting, so her levels of titles and body text stay in place.